# Decision guide: should this Claude Tag request go in a private channel?

With Claude Tag, Claude is a member of a team's channels and is addressed as `@Claude`. Four questions help in deciding whether a piece of work belongs in a private channel.

**Does the work contain information that only specific people should see?** People matters, finance, legal work and a customer escalation with confidential detail are typical cases. Teams already keep such work in a private channel, and Claude keeps the same boundary. Ask Claude in that group's private channel, where its replies are visible only to the members.

**Is the kind of help different there?** A private channel offers the same channel work as a public one, limited to its members. Anyone in the group can correct or continue a thread, Claude uses that channel's history and connected tools, and untagged replies and routines work too.

**Does Claude still know what the wider team taught it?** Yes. Workspace notes are the notes that Claude has saved in public channels, and a private channel benefits from them. The flow runs one way, because the private channel does not add to those notes.

**Does the channel include guests, or is it shared with another company?** In those two cases, an admin setting determines whether Claude answers at all. Where Claude does answer, it keeps to that channel and does not search the rest of the workspace from there, so a task that depends on a workspace-wide search does not fit such a channel.